**Porting a C# integration to Go. In C# I reach Claude Managed Agents on Bedrock at `client.Beta.Agents`, so surely Go is the same?**

Go differs. For the Claude Managed Agents beta on Amazon Bedrock, the Go and Java SDKs place the resources under a Bedrock namespace, while C# and PHP keep them directly under beta. Your Go code needs `client.Beta.Bedrock.Agents`.

| SDK | Agents | Sessions | Memory stores |
| --- | --- | --- | --- |
| Go | `client.Beta.Bedrock.Agents` | `client.Beta.Bedrock.Sessions` | `client.Beta.Bedrock.MemoryStores` |
| Java | `client.beta().bedrock().agents()` | `client.beta().bedrock().sessions()` | `client.beta().bedrock().memoryStores()` |
| C# | `client.Beta.Agents` | `client.Beta.Sessions` | `client.Beta.MemoryStores` |
| PHP | `$client->beta->agents` | `$client->beta->sessions` | `$client->beta->memoryStores` |

Stick to these paths on Amazon Bedrock even where the general Claude Managed Agents guides show other ones.